**Q: Our Claude Code sessions often start in Slack. When the agent proxy exchanges a token for cloud credentials, can I see which conversation was behind it?**

Read `slack_threads` on the `ccr_agent_proxy_anthropic_oidc_token_exchanged` activity from the Compliance API (`GET /v1/compliance/activities`). When the session originated from Slack, this array lists the threads in its provenance, up to 64 entries. An entry looks like this:

```json
{
  "channel_id": "C0123ABCDE",
  "enterprise_id": "E0123ABCDE",
  "team_id": "T0123ABCDE",
  "thread_ts": "1714000000.123456"
}
```

`team_id` is the Slack workspace. `enterprise_id` is empty for workspaces outside an Enterprise Grid. `thread_ts` is empty when no thread is recorded, for example for a session bound to a whole channel, or one that began before its thread existed.